An Anthropic rate-limit entry read through Terraform answers four questions: which entry it is, which group it governs, what the limiter values are and which models it covers. The answers sit in four read-only attributes, `id`, `group`, `limits` and `models`, in that order. They appear on each element of the `items` list returned by `anthropic_rate_limits`, a data source of the public beta Anthropic Terraform provider.

```hcl
data "anthropic_rate_limits" "org" {}

output "entry_ids" {
  value = data.anthropic_rate_limits.org.items[*].id
}
```